**Q: Part of our fleet still calls models older than Claude 4.7. What image limits should I hardcode for those?**

Use 1568 for both numbers. Every Claude model other than Claude 4.7 and later is on the standard image tier: a maximum long edge of 1568 px and a maximum of 1568 visual tokens per image, where the token cost is `ceil(width / 28) * ceil(height / 28)`.

The matching values are easy to confuse, but they are separate checks. A 1120x1120 image passes the edge limit and still costs 40 * 40 = 1600 visual tokens, so a standard-tier model resizes it. Keep the limits per model in your configuration, since Claude 4.7 and later use the high-resolution tier (2576 px, 4784 visual tokens).

```python
STANDARD = {"max_edge": 1568, "max_tokens": 1568}
HIGH_RES = {"max_edge": 2576, "max_tokens": 4784}
```